**What values go in the version and beta headers for a Bedrock agent archive request?**

Anthropic's example request for archiving a Claude Managed Agents agent on Amazon Bedrock sets `anthropic-version` to `2026-10-21` and `anthropic-beta` to `managed-agents-2026-04-01`. In curl, those two headers look like this:

```bash
-H 'anthropic-version: 2026-10-21' \
-H 'anthropic-beta: managed-agents-2026-04-01'
```

The dates in the two values differ, so take care not to swap them: `2026-10-21` belongs to the version header, while `2026-04-01` is the tail of the beta value. Both headers are defined as optional on the endpoint, `POST /anthropic/v1/agents/{agent_id}/archive`, which is part of the beta Claude API.